**If I send a new definition for a tool name Claude already has, do I get a duplicate? And should I update `tools[]` to match?**

No on both counts. With beta header `inline-tools-2026-09-15`, a `tool_addition` block carrying a full `tool_definition` replaces the earlier definition of that name from that point in the conversation onward, and `tools[]` stays exactly as you first sent it:

```python
{"role": "system", "content": [
    {"type": "tool_addition", "tool": {"type": "tool_definition", "definition": {...}}},
]}
```

Append that system message to `messages[]`. The beta is offered on the Claude API, Claude Platform on AWS, Claude Models on Google Cloud (Anthropic managed) and Microsoft Foundry. One exception applies during the beta: the computer use and browser use tools can't be defined inline, so declare them in `tools` and add them by reference with a `tool_reference`.